**I've applied Claude's file edit. What goes in the next request? Just the result?**

Send more than the result. The follow-up Messages API call declares the text editor tool again in `tools`, and `messages` carries the earlier conversation, then Claude's assistant turn with both its text and `tool_use` blocks, then a user turn with the `tool_result`. In the Python SDK:

```python
client = anthropic.Anthropic()

response = client.messages.create(
    model="claude-opus-5-6",
    max_tokens=1024,
    tools=[{"type": "text_editor_20250728", "name": "str_replace_based_edit_tool"}],
    messages=[
        # Previous messages...
        {
            "role": "assistant",
            "content": [
                {"type": "text", "text": "The for loop is missing a colon. Let me fix that."},
                {
                    "type": "tool_use",
                    "id": "toolu_01PqRsTuVwXyZAbCdEfGh",
                    "name": "str_replace_based_edit_tool",
                    "input": {
                        "command": "str_replace",
                        "path": "primes.py",
                        "old_str": "    for num in range(2, limit + 1)",
                        "new_str": "    for num in range(2, limit + 1):",
                    },
                },
            ],
        },
        {
            "role": "user",
            "content": [
                {
                    "type": "tool_result",
                    "tool_use_id": "toolu_01PqRsTuVwXyZAbCdEfGh",
                    "content": "Successfully replaced text at exactly one location.",
                }
            ],
        },
    ],
)
```

The comment stands for everything exchanged before this edit, such as the user's original request.